Zero data retention (ZDR) on Amazon Bedrock comes with a rule about timing your announcement. A company that offers ZDR on Claude models to its customers ("end customers") must hold the news until two things have happened. First, its Anthropic account team has confirmed that ZDR is on. Second, the traffic of eligible end customers has moved to the AWS account that has ZDR. Accepting the terms, opting the account in, or setting the retention mode to `none` doesn't yet allow the company to say that ZDR applies.